**Change directory, then read both logs**

Start from the deployment directory whenever you diagnose a Claude Enterprise MCP tunnel running on Docker Compose; commands run there unless a particular step says otherwise. To follow a failed request, you want a 15-minute window from two places: the tunnel client, which connects to Anthropic, and the proxy, which routes to your MCP server. The first window comes from `docker compose logs --since 15m tunnel-client`, and the second from `docker compose logs --since 15m mcp-proxy`. On research preview tunnels, release 3.0.0 is the earliest that supports this approach.